**Deleting a workspace's Claude data but keeping the app installed**

An organization may want a Slack workspace's Claude Tag data deleted while leaving a workspace admin able to pair again later. That outcome comes from disconnecting the workspace, at `claude.ai/admin-settings/claude-tag`, because the app itself isn't removed. What Anthropic deletes is members' account links, scopes, routines, artifacts, memory, sessions, and transcripts. Account links are treated differently on Enterprise Grid: they survive as long as the Grid itself, or any other workspace in it, remains connected to the Claude organization.